**Q: Microsoft 365 ships in the manifest of Anthropic's Small Business plugin like the other connectors, and it only covers email, correct?**

Neither part is correct. According to the plugin's connector map, Microsoft 365 is not in the manifest; the owner adds it as a custom connector. Salesforce, one of the CRM options, is handled the same way. Microsoft 365 also covers more than email: it is one connector that satisfies two categories. The "Mail" category means either Gmail or Microsoft 365, and the "file store" category means either Google Drive or Microsoft 365. A single Microsoft 365 connection therefore meets a skill's requirement for Mail and its requirement for a file store.